Claude's reply to a past call, along with every message added after it, can stay word for word while the `messages` of that call, with nothing added or dropped, are submitted for summarization. Dividing the history this way satisfies the one condition for kept thinking that concerns cut placement, which is relevant if thinking blocks are returned on a model with preserved thinking. The rest of those conditions must hold as well. Keep-tail compaction, in beta on the Claude Messages API, accepts this as a cut at the end of an earlier request.